The Expo plugin for Claude covers a range of Expo development topics, according to its marketplace listing. It names UI development with Expo Router, SwiftUI and Jetpack Compose components, Tailwind CSS setup, API routes, data fetching, CI/CD workflows, App Store and Play Store deployment, SDK upgrades, DOM components, and dev client distribution.